**Q: What does Claude's Productivity plugin actually do? The name is pretty vague.**

The Productivity plugin does three jobs: it manages tasks, plans your day, and builds up memory of important context about your work. To keep everything organized and on track, it syncs with your calendar, email and chat. It comes with `/memory-management`, a two-tier memory system, and `/update`, which syncs tasks and refreshes memory from your current activity. The plugin is the one suggested for the "Write in my voice" workflow in Claude Cowork. If an admin manages plugins for you, it may not be available to you yet.